Dynamic workflow run threads in Claude Managed Agents (beta) have an extra archiving restriction. A workflow run is something an agent starts to handle work with many pieces, such as hundreds of documents, and it has threads of its own. Such a thread can't be archived while its run is open, which makes it the exception to the general rule that an idle session thread may be archived.